Entry and descent in the model × effort cost walk follow a fixed pattern. This eval-driven search for a cheaper Claude configuration begins at low effort on the highest cost-plausible new-generation model tier. When a cell (a tier at an effort level) passes the quality floor, the walk records it as the incumbent with cost c*, drops that tier's higher-effort cells, and goes down one tier. From that point it enters only cells whose projected cost is under c*.